**Q: Claude Platform on AWS tends to get features the same day as the Claude API, so why would any company deliberately stay on Amazon Bedrock?**

The deciding factor is who operates the service and processes the data. Some organizations in regulated industries require FedRAMP High or need AWS to be the sole data processor, and those organizations should use Claude in Amazon Bedrock. Bedrock runs entirely on AWS-controlled infrastructure, AWS operates the stack, and AWS is the processor for inference data.

Claude Platform on AWS assigns those roles to Anthropic: Anthropic operates the stack and is the inference data processor, while AWS handles authentication, IAM-based access control and AWS Marketplace billing. Whenever Claude has to be AWS-operated, Bedrock is the offering to pick.